Back from a long lunch, the admin for a car-wash chain's booking assistant reruns a command that worked that morning against her Claude Console organization. Now it returns 401. She had signed in with `ant auth login --profile admin --admin` and changed nothing since.

The token with the `org:admin` scope that she stored in `ANTHROPIC_AUTH_TOKEN` is short-lived, and nothing renews it inside that variable. Her first step is to repeat the export, which fetches a new token if the old one has expired:

```bash
export ANTHROPIC_AUTH_TOKEN=$(ant auth print-credentials \
  --profile admin --access-token)
```

Should the 401 responses continue, she signs in again with the `ant` CLI, using exactly the `ant auth login` command she used before, and then runs the export once more. Someone who originally passed `--scope "org:admin"` in place of `--admin` repeats that form.